**Q: What does a service account record from the Claude API actually look like? I need realistic values for a test fixture.**

Anthropic's example 200 response for `GET /v1/organizations/service_accounts`, the List Service Accounts endpoint in the beta organization API, contains one service account. Trimmed to four of its fields, it reads:

```json
{
  "id": "svac_01SDCCSbTxrXDpWc1phhtcfK",
  "name": "ci-deploy-bot",
  "organization_role": "admin",
  "type": "service_account"
}
```

The example's `id` starts with `svac_`, its `type` is `"service_account"`, its `name` is `"ci-deploy-bot"` and its `organization_role` is `"admin"`. The full example object also carries `description` and the `created_*`, `updated_*` and `archived_*` timestamp and actor ID fields. In a real response the object sits in the `data` array, next to the `next_page` cursor.